**Do tools get registered in a separate call before I ask anything?**

*I figured I'd upload my tool to Claude first, then send the user's question afterwards.*

Both go in one body. The first Claude Messages API request of a tool loop defines the tool and asks the question together, using four fields: `model`, `max_tokens`, a `tools` array for the definitions, and a `messages` array for the user's question. A request to `claude-opus-5-6` looks like this:

```json
{
  "model": "claude-opus-5-6",
  "max_tokens": 4096,
  "tools": [
    {
      "name": "get_weather",
      "description": "Get the weather forecast for a city.",
      "input_schema": {
        "type": "object",
        "properties": { "city": { "type": "string" } },
        "required": ["city"]
      }
    }
  ],
  "messages": [{ "role": "user", "content": "What should I pack for Lands End today?" }]
}
```

The second request of the loop sends the same `tools` array again.